**I'm fine with Claude reading my VS Code terminal if it checks with me first, but I never want it listing my tabs. Possible?**

Yes, with two permission rules. In the Claude Code VS Code extension, where terminal and tab lookup needs version 2.1.339 or later, an `ask` rule for a tool makes Claude ask first and a `deny` rule turns the tool off. Put this in `~/.claude/settings.json`:

```json
{
  "permissions": {
    "ask": ["mcp__claude-vscode__getTerminalCommands"],
    "deny": ["mcp__claude-vscode__getOpenEditors"]
  }
}
```

Claude now asks before reading your terminal and can't list your tabs.

Your active file and selection still reach Claude, because they travel separately from these tools. To keep them out of messages, turn off the Attach Selection setting (Claude Code v2.1.300 or later) and the Attach Open File setting.